A build engineer named Tomasz listed just two tools as approved in his Python automation script, assuming Claude would be confined to them. The logs show Claude also attempting a shell command.

He misread `allowed_tools` in the Python Agent SDK's `ClaudeAgentOptions`. This `list[str]`, empty by default, names tools to auto-approve, apart from certain calls that still need approval. It is not a restriction: Claude can still call the session's other tools. Blocking a tool takes the `disallowed_tools` option:

```python
from claude_agent_sdk import ClaudeAgentOptions

options = ClaudeAgentOptions(
    allowed_tools=["Write", "Edit"],  # auto-approved
    disallowed_tools=["Bash"],        # blocked
)
```

The list has one side effect. If Tomasz names one of Claude Code's task-tracking tools in `allowed_tools`, Claude Code also opts the session in to them.